"Speech Input Language" is the setting in Claude for iOS and Android that controls which language dictation, the feature for speaking prompts instead of typing them, uses. To reach it, tap your initials in the upper right corner and select "Speech Input Language." Then choose the preferred language from the dropdown. Options other than English are in beta.